**Key problems that only appear at attach time**

On one platform, attaching a customer-managed encryption key (CMEK) to a workspace is the moment when problems with the key surface, because no **Verify** step comes before it. That platform is Claude Platform on AWS. Before attaching, confirm that the key is enabled and single-Region and that it shares the workspace's AWS account and region. Also confirm that the principal you're signed in as holds `kms:Encrypt`, `kms:Decrypt` and `kms:DescribeKey` on it.